**`limit` and `order` on List Review Notices**

`limit` and `order` are optional query parameters of `GET /v1/compliance/review/notices` in the Claude API's beta Compliance API. `limit` sets the number of notices per page. It accepts values between 1 and 100 and defaults to 20. `order` sets the sort direction, applied by `created_at` and then by `id`. It takes `asc` for oldest first or `desc` for newest first, and `desc` is the default.

```bash
curl "https://api.anthropic.com/v1/compliance/review/notices?limit=100&order=asc" \
    -H 'anthropic-version: 2026-10-21' \
    -H "Authorization: Bearer $ANTHROPIC_API_KEY"
```